A new version of an existing skill can still be created on Claude Platform on AWS after an IAM policy denies `aws-external-anthropic:Create*`. Likewise, a version can still be removed when `aws-external-anthropic:Delete*` is denied. The reason is that `POST /v1/skills/{id}/versions` and `DELETE /v1/skills/{id}/versions/{version}` belong to an action that neither wildcard matches, `UpdateSkill`. An administrator who wants no writes under `/v1/skills` denies it together with `CreateSkill` and `DeleteSkill`.